**Eight tools total. Is tool search worth it?**

Probably not for speed. In the Claude Agent SDK, tool search means that the agent finds and loads tool definitions on demand, and each search costs one extra round-trip. With a large tool set, that cost is offset because the context is smaller on every turn. With fewer than about 10 tools whose definitions fit comfortably in the context window, loading everything upfront is typically faster. Your eight tools fall in that range as long as their definitions fit comfortably. Since tool search is on by default, you would set the `ENABLE_TOOL_SEARCH` environment variable to `false` to load all definitions on every turn.